`thinking: {type: "disabled"}` fails on Claude Sonnet 5.5 with a Claude API 400 that begins `To turn thinking off on this model, send "thinking": {"type": "between_tools"}`. Following that advice works under three conditions: effort is `high` or below, no other `thinking` field is present, and effort is not changed per message.

```json
"thinking": {"type": "between_tools"},
"output_config": {"effort": "high"}
```

The other option is to leave thinking on and choose a lower effort.